**Q: Order of operations for killing a Claude Tag plugin in Slack: Bundles first or CI first?**

Pipeline first. Take the plugin out of any list that your pipeline sends, so that it isn't added back after you clean up.

Then move to the Bundles through the Claude Tag API (beta, Claude Enterprise organizations only). List them, read each one's plugins, and note which hold the plugin. For each of those, send an update with the freshly read list minus that ID.

Finish in claude.ai: remove the plugin from any Bundle that the API refuses to change and from other attachments, such as a Slack workspace or channel. Even after all this, a session that's already running might keep the plugin.